**Q: Is there a standard set of non-quality metrics that every Claude app eval should report? I'd like one template for both our live chat assistant and our structured extraction job.**

No single set fits both, because the side-channel metrics that matter (per-case measurements other than output quality) depend on the product flow. The candidates are output length, tool-call count, refusals, hitting `max_tokens`, format adherence, cost and latency. Go through them once per flow.

Ask two things about each: does it matter here, and does it carry a hard product ceiling? A ceiling is a limit that the product can't exceed, such as "must answer in under 10 s". Your chat assistant might have a latency requirement of that kind, while format adherence is the more obvious candidate for the extraction job, since its output is structured.